# The Delete Skill endpoint of the Claude API

The Claude API's beta reference includes an endpoint named Delete Skill, which removes a skill. A client calls it by sending an HTTP `DELETE` request to `/v1/skills/{skill_id}`.

## Naming the skill

The endpoint has a single path parameter, `skill_id`. It is a string, and it is the unique identifier of the skill to remove. An ID can look like `skill_01JAbcdefghijklmnopqrstuvw`, but the format and length of skill IDs may change over time. A client therefore cannot count on today's pattern staying the same.

## Headers

Three request headers are defined for Delete Skill, and each one is optional:

| Header | Type |
|---|---|
| `anthropic-version` | string |
| `anthropic-beta` | array of AnthropicBeta values |
| `anthropic-workspace-id` | string |

Credentials are sent in addition to these headers. A call to `api.anthropic.com`, for instance, carries the API key in an `Authorization: Bearer` header.

## The return value

Delete Skill returns an object of type `BetaDeletedSkill`. A response with HTTP status 200 looks like this:

```json
{
  "id": "skill_01JAbcdefghijklmnopqrstuvw",
  "skill_id": "skill_01JAbcdefghijklmnopqrstuvw",
  "type": "skill_deleted"
}
```

In this example, `type` has the value `skill_deleted`, and the skill's ID appears twice, once under `id` and once under `skill_id`.